How a Claude Enterprise organization provisions its members decides where its groups for role-based permissions can come from. An organization on Invite only or JIT provisioning has a single option, which is to create groups manually in Claude, because groups synced from an identity provider are unsupported for role-based access control in those two modes. An organization that wants to reuse groups already defined in its identity provider, rather than re-creating them, does so through SCIM directory sync.